A marketing-copy generator built in Rust shows Claude's draft live, and its owner wants a footer reporting how many tokens each draft used. The developer considered estimating the count from the printed characters. The Claude API Rust SDK supplies the real figure. On an accumulating stream, meaning one opened with `accumulate()` before `.await`, `stream.final_message().await?` returns the complete message, usage included. It can be called once the event loop has finished.

```rust
let mut stream = client.messages().create_stream(params).accumulate().await?;
while let Some(event) = stream.try_next().await? {
    if let Some(text) = event.text_delta() {
        print!("{text}");
    }
}
let message = stream.final_message().await?;
println!("\n{} output tokens", message.usage.output_tokens);
```

The field `message.usage.output_tokens` gives the output token count for the footer, and `message` is the complete draft that was just streamed.